# Timeline of a Full Protocol run and the files it saves

In Full Protocol Mode, the clinical-trial-protocol-skill (GitHub repository anthropics/healthcare) moves through six steps. It keeps all analysis data as waypoints, which are JSON or markdown files in the `waypoints/` directory.

**Step 0, Initialize Intervention.** The user describes the device or drug. The file `intervention_metadata.json` records intervention info, status and initial context. Any substantial documentation, technical specifications or research data supplied here is kept under its `initial_context` field, which later steps consult to develop the protocol with more information.

**Step 1, Research Similar Protocols.** Similar trials, FDA guidance and recommendations are stored in `01_clinical_research_summary.json`.

**Step 2, Protocol Foundation.** Sections 1-6, covering foundation, design and population, are written to `02_protocol_foundation.md`.

**Step 3, Protocol Intervention.** Sections 7-8, the intervention details, are written to `03_protocol_intervention.md`.

**Step 4, Protocol Operations.** Sections 9-12, covering assessments, statistics and operations, are written to `04_protocol_operations.md`. This step also concatenates the complete protocol into `02_protocol_draft.md`, a file whose name begins with 02 although Step 4 assembles it.

**Step 5, Generate Protocol.** The skill creates a professional file ready for stakeholder review.

Two more waypoints accompany the draft. Protocol metadata is held in `02_protocol_metadata.json`, and the statistical sample size calculation is held in `02_sample_size_calculation.json`. For statistical power analysis the skill ships the utility `scripts/sample_size_calculator.py`, which the skill itself labels as validated. Its README nonetheless warns that generated protocols are preliminary and do not replace review by a professional biostatistician.